The Claude for Small Business plugin is an add-on for Claude that runs multi-step business workflows from a short prompt. It has to be installed and set up in Claude first. Once it is, one request can draw on the tools a small business already works in, such as accounting books, payments, a CRM and an inbox. The plugin does this through skills, which are sets of instructions Claude follows for a given job. Its skills include /monday-brief, /close-month, /plan-payroll and /invoice-chase.